`BetaComputerConfirmContext`, imported from `@anthropic-ai/sdk/helpers/beta/toolsets`, is the argument of a `confirm` callback for the Anthropic TypeScript SDK's beta computer toolset. It exposes the tool as `ctx.member` and its input as `ctx.input`. The pattern below approves a call automatically unless it is `type`, `key` or `hold_key` or has a non-empty `text`. Those calls go to a person through `askUser`, your own prompt, with characters outside printable ASCII and newline shown as `\u{hex}` code points.

```ts
import type { BetaComputerConfirmContext } from '@anthropic-ai/sdk/helpers/beta/toolsets';

export async function confirm(ctx: BetaComputerConfirmContext): Promise<boolean> {
  const pressesKeys = 'text' in ctx.input && !!ctx.input.text;
  if (!['type', 'key', 'hold_key'].includes(ctx.member) && !pressesKeys) return true;
  const escape = (ch: string) => `\\u{${ch.codePointAt(0)!.toString(16)}}`;
  return askUser(`Allow ${ctx.member}?\n${JSON.stringify(ctx.input, null, 2).replace(/[^\n -~]/gu, escape)}`);
}
```